**Shared profile or plugin folder? A decision guide for Claude for Legal**

Anthropic's Claude for Legal plugins keep information about a legal team in two places. One is the Company Profile, based on `references/company-profile-template.md`. The other is the set of per-plugin practice profiles, which live alongside it in each plugin's folder. The test for choosing between them is whether a fact is true regardless of which plugin you are using. If it is, it belongs in the Company Profile.

| What you want to record | Where it goes |
|---|---|
| A playbook or review framework | The plugin's practice profile |
| House style | The plugin's practice profile |
| A matter workspace | The plugin's practice profile |
| Overall risk appetite | Company Profile, "Risk posture" |
| The name of the GC or Head of Legal | Company Profile, "Key people" |
| The escalation chain | Company Profile, "Key people", unless marked "set per plugin" |

Risk posture is treated as shared information. Under that heading the template asks for an overall risk appetite of conservative, middle or aggressive. It also asks "what keeps us up at night", meaning the thing that would be a very bad day, and for the question leadership always asks. That last answer can be left as not known yet.

The escalation chain is a field with a choice built in. It can be a list of named people in the form Name → Name → Name, or it can carry the words "set per plugin".

When a shared fact changes, there are two ways to revise the Company Profile: change the file by hand, or run `/cold-start-interview` again from any plugin.